**What `tool_parameters` includes for each tool**

`tool_parameters` on Claude Code's `claude_code.tool_decision` OpenTelemetry event is a JSON string whose fields depend on the tool. With `OTEL_LOG_TOOL_DETAILS=1`, it includes:

| Tool | Fields |
| - | - |
| Bash | `bash_command`, `full_command`, `timeout`, `description`, `dangerouslyDisableSandbox` |
| MCP tools | `mcp_server_name`, `mcp_tool_name` |
| Skill | `skill_name` |
| Agent or legacy Task | `subagent_type` |

The desktop app's workspace bash tool also reports `tool_name` as `Bash`, but its fields are limited to `bash_command`, `full_command`, and `timeout`.